`tool_result` blocks reach Claude on a message thread (Claude API, beta) inside a `user` message on a continue request. After a response containing `tool_use`, run the tool, put the results in that message, and reference the response that asked for them:

```python
thread={"type": "continue", "previous_message_id": first.id},
```

Here `first` is the response with the `tool_use` block. The thread already holds that response, so it must not open your `messages` list. A continue request that begins with the previous response returns an error.